Five subfolders, one for each task, hold the files produced while working toward an equity research initiation report. `Task1_Research` contains `[Company]_Research_Document.md`, `Task2_Model` contains `[Company]_Financial_Model.xlsx`, and `Task3_Valuation` contains `[Company]_Valuation_Analysis.pdf`. `Task4_Charts` stores 25–35 files such as `chart_01.png`, while `Task5_Report` stores `[Company]_Initiation_Report.docx`. This project folder layout is the one recommended by the initiating-coverage skill in Anthropic's financial-services repository.